**Thinking and effort are separate settings in the Claude Messages API, so I can turn thinking off and still use any effort level, right?**

Not on every model. Several Claude models let you turn off thinking, the reasoning that comes before an answer, only when effort is `high` or lower. Claude Opus 5 and Claude Haiku 5.5 have that ceiling with `thinking.type` set to `disabled`, and Claude Sonnet 5.5 has it with `between_tools`.

A second limit comes with the first: on models with this ceiling, effort can't change partway through a conversation. Pick a level of `high` or below at the start and keep it. Effort still matters with thinking off, since it applies to the text and the tool calls.